Two weeks into paying creators to feature his board game, Kwame has fallen behind. Some people have asked to take part, others have sent in videos, and he wants the performance numbers in front of him before he makes decisions.

For a Hermoso creator campaign, in which a brand pays creators for posts about it, the review-campaign-posts skill covers this. It is part of Hermoso Creators & Affiliates, a plugin in the Claude marketplace. The listing says the skill reviews what creators submitted to the campaign, including the creators waiting to join and the posts waiting for a decision. Those pending posts come with the views, likes and comments each platform reports, so the numbers Kwame reads are the platforms' own reported figures.